# Decision guide: which mechanism should deliver Claude Code managed settings?

Managed settings are the Claude Code settings an organization deploys to all of its developers' machines. There are four ways to deliver them. Each accepts the same policy keys as `settings.json`, apart from a few keys tied to particular sources (the Scope line in each settings reference entry identifies them). The choice therefore depends mostly on how you run your fleet.

**Do you want one place to change policy for a claude.ai organization without touching each machine?** Choose server-managed settings. You deliver them in the claude.ai admin console or on a self-hosted Claude apps gateway. Claude Code fetches them at startup and polls for them hourly.

**Are your devices already managed with MDM or Group Policy?** Choose MDM or OS-level policy. It arrives as a macOS configuration profile or a Windows `HKLM` registry value, pushed through Jamf, Intune, Group Policy or a similar tool. Claude Code reads it at startup and looks for changes every 30 minutes.

**Do you have machines without MDM, Linux hosts, or images you build yourself?** Choose file-based delivery, which places `managed-settings.json` in a system directory on each machine. Claude Code reads it at startup and reloads it when a file changes.

**Are you on Windows and unable to write the machine-level `HKLM` key?** Choose the `HKCU` registry mechanism, which stores the policy as a Windows `HKCU` registry value. It is read at startup and checked for changes every 30 minutes.

| Mechanism | Refresh after startup |
| :- | :- |
| Server-managed | Polled hourly |
| MDM or OS-level | Every 30 minutes |
| File-based | When a file changes |
| `HKCU` registry | Every 30 minutes |